**Active** is the status on the Claude Console's OAuth apps page for a Linked billing app (Claude Platform OAuth, beta) that Anthropic has approved and that is now live. Approval switches the **Who can link** setting to **Any Claude user** and hides the **Test users** list, while the connections those test users made stay in place. The other possible review result is **Not approved**, after which you can't publish the app again yourself.